**For a Zoom Video SDK session, the QoS summary should be under `/metrics/` with the Dashboards endpoints, correct?**

That is mistaken. In the Zoom QSS API, the session operation has its own path prefix and its own tag:

```
GET /videosdk/sessions/{sessionId}/users/qos_summary
```

The QSS reference in the Zoom plugin for Claude (GitHub repository anthropics/knowledge-work-plugins) places it under the Video SDK Sessions tag, where it is the only operation. Its summary is "List session users QoS Summary" and its operation ID is `sessionUsersQOSSummary`. Note that this path says `users`, whereas the two Dashboards endpoints, which cover meetings and webinars under `/metrics/`, say `participants`.